# Questions and answers: tools and events in Claude Managed Agents

*How does my application start a turn?*
It sends a `user.message` event to the session. In the Python SDK (`client.beta`, with `client` an `Anthropic()` instance):

```python
client.beta.sessions.events.send(
    session_id=session.id,
    events=[{"type": "user.message",
             "content": [{"type": "text", "text": "List the most recently updated repos."}]}],
)
```

*Must my application answer the agent's GitHub calls?*
Not when GitHub is attached as an MCP toolset, which points the agent at a Model Context Protocol server with no round trip through your code. Pass both arguments below to `client.beta.agents.create`, keeping `mcp_server_name` identical to the server's `name`:

```python
mcp_servers=[{"type": "url", "name": "github",
              "url": "https://api.githubcopilot.com/mcp/"}],
tools=[{"type": "mcp_toolset", "mcp_server_name": "github",
        "default_config": {"enabled": True,
                           "permission_policy": {"type": "always_allow"}}}],
```

*Which calls does it answer, then?*
Custom tools, such as an `escalate` tool that asks for a human decision. The reply uses the same `send` method with a different event type, and it names the tool call being answered:

```python
client.beta.sessions.events.send(
    session_id=session_id,
    events=[{"type": "user.custom_tool_result",
             "custom_tool_use_id": custom_tool_use_id,
             "content": [{"type": "text",
                          "text": json.dumps({"human_decision": decision})}]}],
)
```

*Can I keep a stream open until the reviewer decides?*
For development, yes, since everything stays in one process. For production, no: the open HTTP connection scales badly and is lost if the process restarts. Register a webhook on `session.status_idled` instead, and the session will wait idle until your server responds.

*Does switching to webhooks mean rewriting the reply?*
It does not. The `user.custom_tool_result` code is identical under both approaches.